# Clear and Direct Prompting for Claude

The Claude Academy course "Claude with Amazon Bedrock" teaches a prompting technique called "being clear and direct." The technique rests on one claim about how requests to Claude work: the first line of a prompt is the most important part of the whole request. That line sets the stage for everything that follows, and getting it right can dramatically improve the results.

Two principles apply to this opening line, clarity and directness. Together they call for simple language that leaves no room for ambiguity about what Claude is supposed to do.

**Clarity** concerns what the line communicates. A clear prompt uses simple language that anyone can understand. It states exactly what the writer wants without beating around the bush, and it leads with a straightforward statement of Claude's task.

**Directness** concerns how the request is structured. A direct prompt is phrased as an instruction and not as a question. It begins with a direct action verb, and the course offers "Write," "Create," and "Generate" as examples of such verbs.

Behind both principles is a particular picture of the reader. The course advises that Claude responds best when the prompt treats it like a capable assistant who needs clear direction, rather than someone who has to guess what is wanted. In practice, a prompt author who holds that picture starts with a direct action verb and is specific about the task, so that the first line already tells Claude what job it has been given.